**I'm a developer at a company that uses Claude and I assumed any admin could set up Inference hooks. Is that right? What access do I need?**

Not any admin, no. Inference hooks, the feature that sends governed prompts to your organization's AI security server for an allow or deny verdict before inference, has two requirements. Your organization must be a Claude Enterprise organization, since the feature is offered only there. The person configuring it also needs the `organization:manage` permission in claude.ai, and that permission belongs to just two roles: Owner and Primary owner.

If you hold neither role, ask someone who does to handle the configuration. Developers typically build the AI security server that evaluates the requests.